Which credential belongs in the Terraform-style setup script? A platform engineer at a car rental chatbot company has several on hand and wants the script to register, edit and remove the URLs where Anthropic reports key failures.

Those URLs are organization webhook endpoints, a Claude API beta managed under `/v1/organizations/webhooks` with the beta header `webhooks-2026-10-07`. An Admin API key can make every management request, so it suits a script that does all three jobs.

The other accepted credentials come with limits. An access token with the `org:admin` scope, a personal key or a service account key scoped to the organization can do only what the account's organization role allows: `developer` or `admin` for reading, `admin` for changes. One token is shut out entirely. An `org:admin` token scoped to a workspace other than the organization's default workspace can't make any webhook management request.